`/celigo-troubleshoot` is a slash command in the Celigo plugin for Claude that diagnoses a Celigo flow that is failing, partial, empty or stuck. It reads the flow's runs, errors and execution logs, finds the root cause and says what to fix. The plugin's marketplace listing, written in the user's voice, describes it as "Read-only until I ask for the fix."

```
/celigo-troubleshoot
```